Nine hundred people at an elevator maintenance firm use Claude daily, and the developer of its new request-vetting service has tested her rules on only a few dozen samples. She proposes going live on a Sunday, when mistakes would hurt the fewest people.

Inference hooks, the Claude Enterprise feature that asks her service (the AI security server) for an allow or deny verdict before inference, offers three gentler controls. Shadow mode observes verdicts on live traffic without acting on them, so she can see how the rules behave while nobody is stopped. A rollout percentage limits inspection to a chosen fraction of requests. Exclusions exempt certain members, under a strict condition: the member must be set to **Custom roles** and must also be assigned a chosen role. Anyone who meets only one of those conditions is not exempt.